**Q: I saw blended-revenue-analyst listed in Windsor.ai for CRM & Pipeline. My understanding is that it combines ad spend with analytics and CRM data instead of looking at one system. Correct?**

Correct. The `blended-revenue-analyst` included in the Windsor.ai for CRM & Pipeline plugin for Claude joins ad spend with GA4 (Google Analytics 4) and CRM data through Windsor.ai. Its purpose is to show which channels and campaigns produce leads, deals and won revenue. The measures it uses include cost per lead, cost per opportunity and cost per won deal.